Seven answers are needed to open a matter in the employment-legal plugin of Anthropic's claude-for-legal repository. Claude asks who is represented (for in-house users, the internal business unit), who is on the other side (possibly several parties), what type of matter it is, and how confidential it is. It also asks for 2–5 sentences of key facts covering subject, stakeholders and stakes, for overrides to the practice playbook that apply to this matter, such as "client requires 24-month LoL cap not 12", and for slugs of related matters. This is the intake interview run by `/employment-legal:matter-workspace new <slug>`.